Owning the entire loop, rather than delegating to the Claude API's SDK tool runner (beta), makes sense for three groups of reasons. The first is control that the runner does not expose: a custom transport, request shapes the SDK cannot build, or per-token streaming on SDKs whose runner does not support it. The second is a preference not to take the beta dependency. The third is control flow that does not fit the runner's per-turn hooks, for instance interleaving unrelated work mid-loop.